**Code review: a proposed "watermark cleanup" step**

*Change under review.* A pull request modifies a service that drafts product descriptions with Claude Haiku 4.5 on the Claude API. The author has learned that supported Claude models apply Anthropic's text watermark, which marks output as AI-generated content. The change adds a post-processing step to strip hidden watermark characters, and a second pass to repair wording that the watermark supposedly degrades. The description also worries that the watermark embeds the company's name.

*Comment 1: drop the stripping step.* There is nothing for it to remove. Anthropic's text watermark inserts no hidden characters and adds no tokens to the response.

*Comment 2: drop the repair pass.* Meaning, quality, and readability are all unchanged by the watermark, so the drafts need no correction on its account.

*Comment 3: the company's name is not in the watermark.* It carries no information about the developer who made the request or about that developer's organization.

*Comment 4: no integration change is required.* Requests and response handling can both stay as they are. The exception is narrow: it concerns a service that relies on the watermark and also sets `temperature`, `top_p`, or `top_k`. If this service comes to depend on the watermark, its Claude Haiku 4.5 requests should omit all three sampling parameters.

*Verdict.* Close the pull request without merging.